Structured data goes in, and readable text comes out: that is how tab information travels from your browser to Claude. Your application, which owns the set of tabs and assigns their `tab_id` values, sends a list of tabs plus any side effects in `state_changes`. The Claude API renders the `tabs` array and the download entries among those side effects as text, and Claude sees the rendering rather than the JSON. The structured input is the `browser_state` block of the browser use tool (`browser_toolset_20260801`).